Omar runs support operations for an online shop. His pipeline uses Claude to tag each incoming email as billing, shipping or returns, and to pull out the order number. Having heard that letting the model deliberate first improves answers, he considers applying that to every email.

For this workload it is the wrong choice. Extended thinking, where Claude generates reasoning tokens before its answer, should be skipped for simple classification, extraction or boilerplate. On such tasks it adds latency and cost in tokens without improving the results. Tagging an email is classification, and pulling an order number is extraction. The feature is suited to hard problems such as multi-step logic, debugging or weighing trade-offs. If Omar uses Claude Opus 5, he should know that thinking there is adaptive and on by default, with the `effort` parameter inside `output_config` controlling how much Claude thinks.